A computer science lecturer is preparing a class on how the programmer's job is changing. A student has asked how much shipped code at a real company is still typed by people, and whether anyone checks the rest.

The lecturer can draw on Anthropic's case study of Mercado Libre, the Latin American e-commerce and financial technology company that rolled out Claude Code across its engineering organization. According to the case study, in 2025 about 40% of the code Mercado Libre shipped to production was written by Claude and reviewed by a human engineer before release. That answers the second half of the question for 2025: an engineer checked the code before it went out. By 2026, the case study says, human-written code had become the exception at Mercado Libre.